Weeks of tuning a Claude-powered real-estate listing writer produced a new model, effort level and prompt. The developer ran one last eval of the combined changes, and the result narrowly missed a required threshold. She is tempted to study that run's failures, adjust the prompt and try again until it passes.

That last run is the joint confirm of an eval-driven cost-reduction search, a check of the chosen configuration as a whole, and it supplies the overall stopping rule. Its gates are the criteria that the configuration has to meet. When the joint confirm passes its gates, the configuration ships. When it fails, the outcome is an honest report of the best gated configuration, and the search is not rerun on the confirm data.

In her case the confirm failed, so she leaves its results out of further tuning. She reports the best gated configuration and states that the final check did not pass.